**Q: I make loads of typos when writing prompts. Does Claude Code flag misspellings as I type, or do I need something extra?**

It can flag them, and you do need one extra piece. The `spellcheck` setting underlines misspelled words in Claude Code's prompt input, using a spell checker that you install yourself.

The key's scope is user or managed, so put it in your user settings at `~/.claude/settings.json`, or have it delivered through the managed settings your organization deploys. It cannot go in a project's `.claude/settings.json` or in the local file, `.claude/settings.local.json`.